When one parent-organization key reads Access Transparency data for three enrolled child organizations, it is reading three different logs, not one combined record. A checkpoint saved for the first child, meaning a signed commitment to that log's entries so far, belongs to that child alone. The origin string that identifies the log also differs from child to child. This separation is how Anthropic's transparency log, a beta feature read through the Compliance API, is organized: one log, one origin and one saved checkpoint per child organization.